**Advisor tool token usage: visible in Claude API traces or not?**

Visible since December 16, 2026. On that date, API tracing, the feature that exports OpenTelemetry spans for your Claude API requests, began covering the calls that the advisor tool makes to its own model.

Every such call has a span named `anthropic.model_request`, and the span carries two things: the advisor's model and the token usage. If the advisor tool calls its model three times, you get three of these spans. To see which model advised and how many tokens it consumed, look for the advisor's `anthropic.model_request` spans in the destination that receives your traces.